**Support for delayed async output varies from thread to thread**

Two conversations can both use async tools on Claude Messages API message threads (beta header `message-threads-2026-08-12`) and behave differently. One takes a late result, the output of an async call sent in a later request, while the other takes none at all. Nothing tells your code beforehand which kind it has. You find out by sending the result in a continue request, which holds just the new messages, and seeing it fail. The failure may recur with each later result on some threads. It arrives as HTTP 404 with the error code `thread_not_found`.